Agents at an elevator-maintenance firm stopped signing in to the parts supplier on Monday. Over the weekend, someone had edited the HashiCorp Vault `mount` value in the agent server's settings.

On self-hosted Claude Managed Agents, the `secret_store` section tells the server where in your secret manager it keeps the secrets of vault credentials. The server loses track of the secrets it wrote earlier after any of these edits:

* Changing `type`, `prefix`, `region`, `project`, `vault_url`, `mount` or `namespace`. The last two are optional and belong to HashiCorp Vault.
* Pointing `address` at a different Vault.
* Removing the `secret_store` section.

For the elevator firm, the repair is to put the previous `mount` value back, because restoring the old values is the only way the server finds those secrets again. On a new deployment, settle all of these settings before the server stores its first credential.